At an agency, Marcus splits his week between two client engagements. Finance asks which engagement his Claude Code usage belongs to, and he has been keeping a spreadsheet of session start times to answer them.

If his company runs a Claude apps gateway, a setting can name the group directly. Claude Code 2.1.327 (November 17, 2026) added support for naming a session's billing group with the `attributionProject` setting.

The support is for Claude apps gateways that set `admin.billing_group_tag`, so there are two parts. The gateway needs `admin.billing_group_tag` set, and Claude Code needs `attributionProject` naming the billing group for the session. Marcus should first ask the gateway's administrator whether `admin.billing_group_tag` is set, then check with `claude --version` that he is on 2.1.327 or later before relying on `attributionProject`.